Jobs that call Claude stay outside the `production` environment in the Claude Agent SDK for Python's repository, anthropics/claude-agent-sdk-python. The reason given in its CLAUDE.md is that PyPI's trusted publishing grants upload rights only to jobs in that environment. Those upload rights, together with the deploy key, belong to two jobs that make no calls to Claude: `publish` and `release`, both defined in `build-and-publish.yml`.